**Can I delete our hand-written HTTP helper now?**

*All of our Anthropic admin scripts have moved to `client.beta.organization`, apart from two monthly reports that hit `usage_report/messages` and `cost_report`.*

Keep the helper for as long as those reports use the same endpoints. `GET /v1/organizations/usage_report/messages` and `GET /v1/organizations/cost_report` are the Admin API's older usage and cost reports. They are legacy but still supported, and the SDKs don't include them, so raw HTTP is the way to call them. To drop the helper, rebuild the reports on the Usage and Cost Analytics API, which the SDKs do provide as `client.beta.organization.analytics.usage` and `client.beta.organization.analytics.cost`. That API serves both Console and Claude Enterprise organizations.